Every script in Oleg's payments repository pastes the same paragraph about naming rules and test commands into its prompt. When a rule changes, he hunts through five files. He wants one copy that travels with the repository.

CLAUDE.md is the Claude Agent SDK customization method for this. It is a file that belongs to one project, lives on the filesystem, and is committed to version control alongside the project's code. Its scope and reuse stop at that project, which matches rules that only make sense in this repository. The SDK loads it when the `settingSources` option includes `'project'`.

CLAUDE.md can only add guidance; it cannot remove anything. If Oleg's scripts use the `claude_code` preset, the system prompt of the Claude Code CLI, its tool guidance stays in place and its built-in safety instructions are maintained.